Between lessons, a piano teacher gets a message from a parent who wants to add a second weekly session. He needs to find the child's current lesson, see whether he is free on another afternoon, and then put the new booking in his schedule. All of his lessons live in BusyCal on his Mac.

The BusyCal plugin for Claude covers each of those steps. According to its listing in the Claude marketplace, it lets a user search events and tasks, check availability, find free time, and create or update calendar items. Searching turns up the existing lesson, the availability and free-time features show where another one fits, and creating an item records it.

One condition matters: all of this happens through BusyCal on a Mac, which is the setup that the teacher already has.